Kwame contributes to a repository where dozens of people he has never met can merge to `main`, and he'd like Claude to keep his branch current overnight on his personal laptop. A Claude Code watch, the ongoing pull request work started by `/ship` or `/steward`, can do that, but it can also run other people's code on his computer with his credentials.

Claude can merge the base branch into his branch, including scripts that run by themselves. Claude is also instructed to merge in other people's pushes to his branch. One case is held back: if Claude Code sees that such a merge would change its settings, `.mcp.json`, or git's config files, Claude leaves that merge to Kwame.

He should run a watch only where he trusts everyone who can merge to the base branch or push to his branch.